**Q: How do I offer fast mode in Code on managed Claude Desktop?**

Set `supportsFastMode` on the model's entry in `inferenceModels`, the managed configuration key that holds the list of models. Claude Desktop v20.10192.0 (2026-12-29) added this field, and an entry that sets it offers fast mode in Code.

Check your list for duplicates before you deploy. If several `inferenceModels` entries name the same Claude model, `supportsFastMode` has to be set on all of them. With two entries for one Claude model, for example, you add the field to both entries and not only to the first.